An engineer who maintains an internal dashboard runs Claude Code headlessly, with no interactive terminal, and wants to show teammates their session totals and plan consumption. So far she has picked numbers out of a text reply.

The TypeScript Claude Agent SDK offers the data in structured form. Version 0.3.273 added `usage_report`, of type `SDKUsageReport`, on the assistant message that delivers a headless `/usage` result. It holds session totals, the plan's usage rows as the server sends them, and extra usage.

Version 0.3.277 then changed the rows to always carry `severity` and `is_active`, so her code can read both without checking whether they exist. From that version, the report relayed only rows from a live server reply and no rows at all while the usage fetch was failing. Her dashboard should not treat an empty row list as zero usage.